`client.beta.files.list()` is the Python call for `GET /v1/files`, and with a `scope_id` set to a session ID it returns the files scoped to that Claude Managed Agents (beta) session. The filter requires the `managed-agents-2026-04-01` beta header, which has to be passed explicitly through `betas`. The CLI counterpart is `ant beta:files list`.

```python
files = client.beta.files.list(
    scope_id="sesn_abc123",
    betas=["managed-agents-2026-04-01"],
)
for file in files:
    print(file.id, file.filename)
```